**Setting up per-plugin auto-install from a trusted origin**

Per-plugin auto-install lets a `url` marketplace on your inference gateway's or bootstrap server's origin choose which plugins Claude Desktop on 3P installs automatically. Keep the configuration entry's `installationPreference` at `"available"`:

```json
{
  "source": "url",
  "url": "https://plugins.acme.example.com/claude/marketplace.json",
  "credentialKind": "inferenceCredential",
  "installationPreference": "available"
}
```

Then, in `marketplace.json`, add `installationPreference` next to the plugin's `name` with `"auto_install"` or `"required"`, and give the plugin's archive a `sha256`. An entry value of `"auto_install"` or `"required"` covers every plugin instead. Under `"by_plugin"`, a level set in the entry overrides the catalog's.